Passing `suppress_notification: true` works on two calls of the Claude Enterprise Spend Limits API: `POST /v1/organizations/spend_limit_increase_requests/{id}/approve` and `POST /v1/organizations/spend_limit_increase_requests/{id}/deny`. Without it, Anthropic emails the member once their request for a higher spend limit is approved or denied. With it, that email is not sent. The option fits organizations that deliver the news to members through their own system.